**Fields for pointing at a specific subagent in `anthropic_beta_agent`?**

An `agent` entry in `multiagent.multiagent_20261001.subagents.enabled.predefined_agents`, the list of agents that can be spawned as session threads, has two fields in the Anthropic Terraform provider, and both are optional. `id` is a String holding the agent ID. `version` is a Number naming the specific agent version to use, and it must be at least 1 if you specify it, so `0` is not a valid value. This entry pins version 2 of an `anthropic_beta_agent` resource named `researcher`:

```terraform
predefined_agents = [
  { agent = { id = anthropic_beta_agent.researcher.id, version = 2 } },
]
```